The deciding question after a Claude refusal is whether your retry needs custom logic. If it doesn't, server-side fallback or client-side fallback is the right choice, and the discount is applied for you. A coding tool that writes its own retry, holds a long cached conversation, or wants the next model to continue a half-finished reply is in the other position. That application passes the refusal's token itself, using fallback credit on the Messages API with the `fallback-credit-2026-07-01` beta.